While checking his reorder math, a bike shop owner finds that inner tubes come out below zero, and he is unsure what to do with the number. The shelf already holds more than the formula asks for.

For the inventory-planner skill in Anthropic's small-business plugin, the rule is that Claude never returns a negative reorder quantity. The quantity comes from this formula:

```
order_qty = target − stock_on_hand − units_on_order
```

The target is 60 days of selling plus the lead time, at the 28-day sales rate. When stock on hand and units already on order add up to more than that target, the result drops below zero. A negative result means there is already enough stock, so the item gets no order and goes on the no-action list.